Two teams can hold the same kind of outdated Claude API credential and still end up with different replacements. One team's service has an identity provider, so it adopts Workload Identity Federation. The other team's code has no identity provider and does not run on a developer's own computer, so it gets a personal or service account key. A developer running code on their own computer would pick CLI sign-in. On Claude Platform, the location of the code decides what succeeds a legacy workspace key.